# Worked example: limiting Claude Code mods to approved marketplaces

An administrator wants developers to use any Claude Code mod (a plugin that runs code inside Claude Code) from marketplaces the company approves outside claude.ai, and from nowhere else.

**Starting point.** The company has no plugin controls. Developers can load a mod from whichever marketplace they like, point `--plugin-dir` at any directory, or have Claude write one during a session. Plugins synced from claude.ai and skills-directory plugins can carry mods too.

**Step 1: add a marketplace allowlist, without `skills-dir`.** Marketplace installs are now limited to the list. Because `skills-dir` is missing, mods Claude writes in a session no longer load and skills-directory plugins stop being a route. Had the entry been included, both would remain. `--plugin-dir` still works for any directory.

**Step 2: turn on `disableSideloadFlags`** in managed settings:

```json
{
  "disableSideloadFlags": true
}
```

Claude Code now rejects `--plugin-dir` and `--plugin-url` at startup, and this setting on its own also keeps session-written mods from loading. There is a side effect to plan for: `--agents` and `--mcp-config` are rejected as well, so developers who start Claude Code with either flag are affected.

**Step 3: stop plugins synced from claude.ai.** The first two steps leave this route open, and a synced plugin can contain a mod.

All three steps together make up the policy. If the administrator had preferred to permit any mod and police it with company code, the setup would instead be to install the company's own mod and list it in `prependPlugins` with `sec-default@builtin`, the built-in guard.